A field technician configures equipment at remote sites where the laptop has no internet for days. He uses Claude Code plugins from a marketplace, and he has been copying the cached marketplace files to a backup folder before each trip in case an attempted update fails out there.

Claude Code 2.1.90, released April 1, 2026, added an environment variable for this case: `CLAUDE_CODE_PLUGIN_KEEP_MARKETPLACE_ON_FAILURE`. With it, Claude Code keeps the existing plugin marketplace cache when `git pull` fails. Offline environments like his were the use named for it.

He sets the variable in the environment from which he launches Claude Code. What he keeps is the cache as it already stands, so the marketplace contents stay as old as his last successful update.